Thinking block clearing removes older thinking blocks from a conversation's context. It is useful on Claude Haiku 5.5, which keeps the thinking blocks of every earlier assistant turn and counts them as input tokens; Claude Haiku 4.5 kept only those from the latest turn. As a result, multi-turn conversations on Claude Haiku 5.5 carry more input tokens than its newer tokenizer would account for alone.